**`--api-key-stdin` and `--auth-token-stdin` beat the Google Cloud settings**

`--api-key-stdin` and `--auth-token-stdin` are `ant` CLI flags that each outrank the settings for Claude Models on Google Cloud (Anthropic managed). The `--profile` flag does too, along with the variables `ANTHROPIC_API_KEY`, `ANTHROPIC_AUTH_TOKEN` and `ANTHROPIC_PROFILE`. To use that platform with the latest `ant` (1.43.0 or later), omit the three flags and unset the three variables.

```bash
unset ANTHROPIC_API_KEY ANTHROPIC_AUTH_TOKEN ANTHROPIC_PROFILE
```